**Last night a Ruby batch script of mine hit a refusal from `claude-fable-5-2`, and that item just ended with no answer. No second attempt, nothing. Is that a bug?**

That is the expected behavior. Refusal fallbacks on the Claude API, where another model is named to take over a refused request, are opt-in. If your request didn't ask for one, a refusal simply stops there.

For this reason, new code for Claude Fable 5.2 should send the server-side `fallbacks` parameter by default. In the Anthropic Ruby SDK it belongs on the beta messages call, for example `fallbacks: [{model: "claude-opus-4-8"}]`, together with the beta header `server-side-fallback-2026-07-01`. Providers that lack server-side support are the exception: there you omit `fallbacks` and let the SDK retry through `Anthropic::BetaRefusalFallbackMiddleware`.